Building an agent in Claude Managed Agents on Claude Mythos 5.2, Mythos 5.1 or Mythos 5 with a pinned inference geography points to one platform, the Claude API. Plain Messages API calls to those three models have a second choice, Claude Models on Google Cloud (Anthropic managed), although neither workspace geo nor workspace inference geo settings can be configured there. Mythos models are absent from the Claude Platform on AWS list altogether. The capability in question is data residency, applied through `inference_geo`.